Searching Claude Console for a Claude Enterprise parent organization turns up nothing, because such an organization is not listed there. It has no Admin API key either, so a developer cannot pull its usage or cost figures with that kind of credential. What remains is a single way in to the data for the parent organization, and that is the Analytics API key.